Dana, a technical writer, has a cluttered conversation in Claude Code and wants a clean slate. A documentation build is still running on a connected server, though, and she has put off clearing the chat for fear of losing its output.

She can go ahead. The build is an MCP task, a long job that a Model Context Protocol (MCP) server runs itself, supported in Claude Code v2.1.304 or later. If she runs `/clear` or `/branch`, or uses `/resume` to switch to another session that isn't running in the background, the result is delivered to whichever conversation she is currently in. This holds as long as Claude Code stays open.

Quitting changes the procedure. After an exit, she runs `claude --resume` and picks the session in which the task started.